Change requests at a grocery cooperative must list every side effect and say whether each can be reversed. An engineer is filling one out for the workspace behind an internal supplier-email drafter on Claude Platform on AWS.

The change turns on Enterprise Frontier Safeguards (EFS, in beta), and one side effect belongs in the irreversible column. Turning on EFS also turns on Access Transparency for that workspace, unless it's on already. Access Transparency records Anthropic personnel access to the data that it covers, and it can't be turned off.

The request should list a prerequisite too. Access Transparency can't turn on while the Compliance API, which records the organization's activity, is off, and in that state Anthropic refuses the save. Before saving on the Data retention page, the engineer checks the **Compliance API** toggle on the Compliance page in the Claude Console.